`messages`, `system`, `thinking` and `tools` can all appear in the body of a beta token counting request for Claude on Google Cloud (Google managed), next to `anthropic_version` and `model`. `messages` holds the conversation turns, `system` is given as an array of text blocks, `thinking` takes a value such as `{"type": "adaptive"}`, and each entry in `tools` has a `name` and an `input_schema`:

```json
{
  "anthropic_version": "2026-10-21",
  "model": "claude-opus-5-5",
  "messages": [{"content": "Hello, world", "role": "user"}],
  "system": [{"text": "Today's date is 2024-06-01.", "type": "text"}],
  "thinking": {"type": "adaptive"},
  "tools": [
    {
      "input_schema": {
        "type": "object",
        "properties": {"location": {"type": "string"}},
        "required": ["location"]
      },
      "name": "name"
    }
  ]
}
```